An event-catering company is building an admin page in PHP that lists the supplier logins Claude uses, each with Edit and Remove buttons. All rows load, but both buttons fail on two of them.

Those two rows are read-only credentials in a Claude Tag Bundle. The Claude Tag API, which is in beta and available only to Claude Enterprise organizations, can still read a credential whose `read_only` field is `true` (`readOnly` in PHP and Java, `ReadOnly` in C# and Go). It won't alter one: `POST /credentials/{credential_id}` to update and `DELETE /credentials/{credential_id}` to delete both return `400` with `credential_read_only`.

People change and delete such credentials in claude.ai. The page should keep showing every row, disable both buttons when `readOnly` is `true`, and tell the admin to make the change in claude.ai.